Claude Sonnet 5.5 was given hundreds of real support use cases, covering both replies and escalation requests, by a customer quoted on Anthropic's Claude Platform page. That customer said the model made fewer wrong decisions and resolved tickets faster than the Claude models it was using in production at the time. It put the speed gain at a specific figure: "Tickets were processed 20% faster."